**Q: Where can I study MCP transports like STDIO and StreamableHTTP?**

Take the Claude Academy course "Model Context Protocol: Advanced Topics" and go to its second section, "Transports and communication". That section of the MCP (Model Context Protocol) course holds five lessons, listed in this order:

- "JSON message types"
- "The STDIO transport"
- "The StreamableHTTP transport"
- "StreamableHTTP in depth"
- "State and the StreamableHTTP transport"

StreamableHTTP is named in three of the five titles, while STDIO has one lesson of its own. The section starts with "JSON message types", which directly follows "Roots walkthrough", the last lesson of "Core MCP features".